`workflow_run_id` is the field that a Claude Managed Agents (beta) client uses as its key when tracking dynamic workflow runs, the runs an agent starts for work with many pieces. It appears on both `workflow_run.created` and `workflow_run.status_ended`, so a Python set can hold exactly the runs that have begun and not yet ended:

```python
open_runs: set[str] = set()
for event in stream:
    match event.type:
        case "workflow_run.created":
            open_runs.add(event.workflow_run_id)
        case "workflow_run.status_ended":
            open_runs.discard(event.workflow_run_id)
```

A `workflow_run.error` event does not end a run, so it removes nothing from the set.